A podcast production tool drafts show notes from each guest's personal website. Its developer wrapped the Claude API call in a handler for failed HTTP requests, planning to flag episodes whose guest link is dead. The handler never fires, even for links known to be broken.

A failed fetch is not a failed API request. When the web fetch tool hits an error, the Claude API still answers with status 200 (success) and places the error in the response body. Claude receives that error result and continues the turn, so text can follow it.

```json
{
  "type": "web_fetch_tool_result",
  "tool_use_id": "srvtoolu_a93jad",
  "content": {
    "type": "web_fetch_tool_result_error",
    "error_code": "url_not_accessible"
  }
}
```

To flag such episodes, go through the response's `content` array and inspect each `web_fetch_tool_result` block. An inner `type` of `web_fetch_result` marks success, while `web_fetch_tool_result_error` marks failure, and `error_code` gives the reason.